# Decision guide: how often should an MCP tool report progress to Claude Code?

Claude Code applies an idle timeout to every MCP tool call. A timer begins when Claude calls the tool and returns to zero whenever the tool sends a progress update, a short message about how much work is done. A timer that reaches the limit while the tool is still working ends the call. The questions below settle how to space the updates.

**What is the longest safe gap?** Stay well under five minutes. Claude Code has two defaults: five minutes for a server at a URL over HTTP, and 30 minutes for a server on your own computer over stdio. Designing for the shorter one means the tool survives on either connection.

**Does the work divide into short parts?** Send an update as each part completes. A tool that installs software on 12 tablets at about a minute each can report after every tablet.

**Does any single part last several minutes?** Reporting only between parts may leave too long a gap. Consider a tool that backs up three databases at 10 minutes each, reached over HTTP. An update after each backup would arrive too late, because the five-minute timer expires halfway through the first one. The tool should report while it waits, for example every 30 seconds.

**Could the work hang?** A tool that reports while waiting also needs a maximum waiting time. Without one, a job that never completes produces updates indefinitely, and Claude Code could wait for hours.

| Situation | Approach |
|---|---|
| Parts take about a minute | Report after each part |
| One part takes several minutes | Report during the wait, such as every 30 seconds |
| The work might never finish | Add a maximum wait |